Exact row counts from a database migration are useful to an operator while the job is still running, and a paraphrase of them would not do. A long, asynchronous Claude Fable 5 agent can pass such text along verbatim and keep working, without finishing its turn. The mechanism is a send-to-user tool, implemented on the client side. Because tool inputs are never summarized, the message reaches the person intact. Add system prompt wording that asks for the tool, since a definition alone rarely gets it called, and keep narration and internal reasoning out of it.